Over 90 minutes down to about 10: those are the times Miro's Betty Woods gave for her Friday morning project documentation before and after automating it. The longer time came from editing a Miro table one line at a time. With the time recovered, she drafts briefs for the next phase of a project, identifies her team's key wins and solves blockers proactively. The shorter time is how long the job takes Claude Cowork, according to her answers in Anthropic's customer Q&A.